# Geography Versus Channel: Two Revenue Views Compared

Task 2 of the initiating-coverage skill, from the equity-research plugin in Anthropic's financial-services GitHub repository, has Claude break a company's revenue down three ways when building an Excel model. Product or category comes first, at 20-30 rows. The other two views, geography and channel, differ in when they are built and in what their rows hold.

| | By geography | By channel |
|---|---|---|
| When built | Standard part of Step 2 (Model Revenue) | Only if applicable to the company |
| Stated size | 15-20 rows | No row count given |
| Main groups | North America, Europe, Asia-Pacific, Rest of World | Direct Sales, E-commerce/Online, Wholesale/Partner, Retail Stores, Other Channels |
| Detail rows | Countries within a region | Store data within retail |
| Last row | TOTAL REVENUE | TOTAL REVENUE |

In the geography template, North America contains the United States, Canada and Mexico. Europe contains the UK, Germany, France and Other Europe. Asia-Pacific and Rest of World are marked as having a similar structure, with no countries named. Every region ends with three summary rows: a regional total, a percent of total, and year-over-year growth percent.

The channel template is flatter. Direct sales, e-commerce or online sales, wholesale or partner sales, and other channels each occupy a single row. Retail Stores is the only group that expands, and it has three rows: revenue from company-owned stores, store count, and sales per store. Unlike the geography template, the channel template shows no rows for percent of total or for growth.